**I'm writing up Claude's multilingual benchmark figures for an internal review. What caveats about test conditions should go in the footnote?**

Two belong there. First, every published Global-MMLU score for Claude Fable 5.2, Claude Opus 5.6, Claude Sonnet 5.6 and Claude Haiku 5.5 was produced with adaptive thinking at the `max` effort level. Second, some questions are left out of the scores: those that safety classifiers blocked and those that went unanswered. The exclusions amount to at most 1.7 percent of the questions for each score. Your footnote should also explain the metric itself. Global-MMLU extends the MMLU test set to 42 languages, the scores are zero-shot, and each one is a percentage of the same model's English score.